**What does `prefix_diff.py --scan` actually look for? I'd like to know its coverage before I run it on our Claude API agent.**

The scan targets code patterns that tend to alter content you have already sent, which invalidates thinking blocks on preserved thinking models such as Claude Fable 5.1 and Claude Mythos 5.2. Those models require the system prompt, tools and earlier messages to match what produced each block. The patterns it flags:

- timestamps and environment reads inside prompt builders
- slicing of the messages array
- tool lists mutated after the session starts
- an opening message rebuilt from state
- tool results trimmed after the fact
- reminder tags stripped with a regex
- thinking blocks filtered out
- round trips through the app's own message model
- media caps and URL re-signing

Results come back as `file:line` entries grouped by cause.